**`:"session.status_terminated"`: the branch with a bare `break` (Ruby SDK)**

`:"session.status_terminated"` ends a Ruby event loop for Claude Managed Agents (beta) with no condition attached: its branch holds only `break`. Its neighbor `:"session.error"` gets the opposite treatment. That branch prints a message and lets the loop continue, since work can stay open after an error.

```ruby
in :"session.error"
  puts "\n[Error: #{event.error&.message || "unknown"}]"
in :"session.status_terminated"
  break
```

In the printed line, Ruby's safe-navigation operator `&.` avoids a failure when `event.error` is nil, and `"unknown"` stands in when no message is available.